The review-reputation skill in Anthropic's Small Business plugin answers a negative review in four parts, in a fixed order. First, name the specific thing that went wrong, such as "You waited nine days for a part", and avoid "we're sorry for your experience." Second, say what changed if anything genuinely did, and otherwise skip the step rather than invent a policy. Third, move the conversation offline with a real route, meaning a name and a number, not "please contact us." Fourth, stop, adding no policy explanation and no context about how busy the season was.